**I handle rights for an author but don't own the copyright myself. Can I still send Anthropic an infringement claim about a Claude user, and what am I swearing to?**

Yes, provided you are authorized to act on the copyright owner's behalf. Every written copyright infringement claim to Anthropic must include a statement by you, made under penalty of perjury, that covers two points. The first is that the information in your notice is accurate. The second is that you are either the copyright owner or someone authorized to act for the owner. In your case, you would be attesting to the second option, that the author authorized you to act.